The growth-pulse skill in Anthropic's Small Business plugin computes five views and gives each a status using cutoffs in `reference/thresholds.md`. Channel trend compares revenue by channel with last period and, where available, the same period last year. Funnel conversion tracks leads in, qualified, opportunities and won, with step conversion rates and the biggest drop-off. Campaign return covers spend versus attributed revenue per campaign, plus cost per lead. Product performance lists the top three and bottom three by revenue and by growth rate. Customer sentiment covers review scores, review themes, disputes and churn signals. A view lacking data is marked "n/a" and named in the appendix.